**Code review: a Python reporting helper for Claude Code, June 2025**

The pull request pinned Claude Code 1.0.23 (June 16, 2025) and added a dependency plus a small helper. In the helper, `result` is a dictionary holding the SDK's fields.

```
pip install claude-code-sdk
```

```python
cost = result["total_cost"]
```

**The dependency.** Approved. Version 1.0.23 released the Python SDK with exactly that install command. The TypeScript SDK came out in the same version and was imported as `@anthropic-ai/claude-code`, which matters if the front-end team ports this helper.

**The cost field.** Change requested. Version 1.0.22 (June 12, 2025) renamed the SDK field `total_cost` to `total_cost_usd`, and the pinned version is later than that:

```python
cost = result["total_cost_usd"]
```

**Sub-task messages.** The description says the helper will also read output from print mode (the `-p` flag). Claude Code 1.0.17 (June 9, 2025) began emitting messages from sub-tasks in that mode. The property to look for is `parent_tool_use_id`, so the report should use it to tell those messages apart.

**Working directories.** The job needs a second repository. Version 1.0.18 (June 9, 2025) added the `--add-dir` CLI argument for specifying additional working directories, so it is available at this pin. That release also added `CLAUDE_BASH_MAINTAIN_PROJECT_WORKING_DIR`, an environment variable that freezes the working directory for bash commands.

**An outdated comment.** The description claims that streaming input needs `-p`. Version 1.0.18 added streaming input support without requiring that flag, so the claim should be removed.